Working over SSH, the developer of a seed bank's inventory assistant has generated a certificate authority on a remote server and has its public certificate only as terminal text. Copying a file to her laptop is unnecessary. MCP tunnels (research preview on Claude Platform) route traffic to private MCP servers, and the **Add certificate** modal window on a tunnel's detail page in the Claude Console accepts a CA certificate by any of three routes:

- pasting the PEM block directly, which fits this case
- clicking **Choose file** and picking a `.pem`, `.crt`, or `.cer` file
- dragging the file onto the text area

She must take care over what she selects in the terminal. The window rejects private-key material, and it rejects anything that isn't a `BEGIN CERTIFICATE` block. An uploaded file can be at most 8 kB.